The Design plugin for Claude Cowork supports design workflows from exploration to pixel-perfect specs. It covers six areas: critique, design system management, UX writing, accessibility audits, research synthesis and dev handoff. One of its skills, `/ux-copy`, writes or reviews UX copy, the text in a product's interface, including microcopy, error messages, empty states and CTAs (calls to action). The plugin may not be available yet where an admin manages plugins.